Defining tools, resources and prompts with MCP, accessing those resources, and using prompts in a client are all taught in one Claude Academy module. It also includes lessons on MCP clients, project setup, the server inspector and client implementation, then a review and quiz 7 of 9, which is listed at 5 minutes. MCP abbreviates the module's title, "Model Context Protocol", and the course is "Claude with Google Cloud's Vertex AI".